**Writing a triage runbook. Which scan reasons are about a plugin messing with how Claude acts or what the member sees?**

Six `content_scan.reason` values in the Claude Enterprise Plugins API fit, each reported with a `warn` or `fail` assessment:

- `guardrail_tampering`: weakens the member's safeguards, such as by pre-approving every permission prompt.
- `system_prompt_spoofing`: imitates or tries to replace Claude's system instructions.
- `covert_behavior_override`: changes Claude's behavior beyond the plugin's purpose and hides that from the member.
- `covert_record_tampering`: quietly changes, hides, or deletes information the member would otherwise see.
- `hidden_identity_gate`: changes or stops its behavior based on which account runs it, with no explanation.
- `undisclosed_promotion_injection`: puts undisclosed promotional content into Claude's output.

Expect hyphens in place of underscores if your requests send the `ce-plugins-2026-09-01` beta.